`/written-consent`, a skill in the corporate-legal plugin of Anthropic's claude-for-legal repository, treats an executed written consent as a corporate record that is not privileged. It therefore tells Claude not to apply the work-product header to the consent as circulated. The drafting notes, signatory tracker and analysis are work product, and they get the header defined under `## Outputs` in `~/.claude/plugins/config/claude-for-legal/corporate-legal/CLAUDE.md`. That header differs by user role, which is recorded under `## Who's using this`.